Some AI deployments compound and others stall, and Anthropic wrote about why this happens in material aimed at enterprise leaders. The same material uses the phrase "agentic thinking divide" and describes how to get past that divide. These two linked topics are listed first among the contents of the guide "Building AI agents for the enterprise," which Anthropic announced on April 30, 2026.